When a curriculum, unit, lesson or resource is being created or reviewed, Oak National Academy's six curriculum principles can be tied to Oak's live curriculum data. The Oak Curriculum MCP server is the means used for that grounding. In the Oak National Academy plugin for Claude, the component that works this way is named `oak-curriculum-principles-mcp-enabled`.